**Q: The upstream weather API sometimes leaves fields out. How does the Ruby MCP sample's alerts tool still satisfy its output schema?**

It substitutes a default string for each missing value. The `get_alerts` tool in the Model Context Protocol (MCP) weather tutorial, built on the Ruby MCP SDK, marks all five alert fields as required, so it fills every one while mapping the National Weather Service response, held in `data`:

```ruby
alerts = data["features"].map do |feature|
  properties = feature["properties"] || {}
  {
    event: properties["event"] || "Unknown",
    area: properties["areaDesc"] || "Unknown",
    severity: properties["severity"] || "Unknown",
    description: properties["description"] || "No description available",
    instructions: properties["instruction"] || "No specific instructions provided"
  }
end
```

Two fields are renamed along the way: `area` comes from the service's `areaDesc`, and `instructions` comes from the singular `instruction`.